A marketing coordinator has noticed that Claude can hand her an actual file in the chat window and can edit documents there too. She asks a colleague in engineering what makes this work, and whether it is related to what developers use through code.

Her colleague shows her the Claude Skills Cookbook, part of Anthropic's anthropics/claude-cookbooks repository on GitHub. The cookbook says that Skills, which are packages of instructions, executable code and resources that give Claude specialized capabilities, power Claude's ability to create and edit documents directly in Claude.ai and the desktop app. To see this in action, the cookbook points readers to Anthropic's announcement "Claude Creates Files" at https://www.anthropic.com/news/create-files. The cookbook itself teaches developers to use Skills for Excel, PowerPoint and PDF creation from their own code.